`"between_tools"` is a `thinking.type` value in the Claude Messages API that turns off up-front thinking while progress updates come back with text. It takes no other fields. Claude Sonnet 5.5 is the only model that accepts it, and only at `low`, `medium` or `high` effort; at `xhigh` or `max` the request fails with a 400 error. All other Claude models return a 400 error for this value.

```json
{"thinking": {"type": "between_tools"}}
```